A wedding-photography service refunds a customer credit whenever an album-captioning session on Claude Managed Agents is reported as terminated. The finance sheet shows refunds even for albums that were captioned perfectly.

The name misleads: the webhook `session.status_terminated` fires when a session ends, on completion or on error. It is not an error-only signal, and its payload holds only the event type and resource IDs. Treat it as "this session is over," fetch the session by `data.session_id` for its current state, and decide on the refund from what actually happened.

If the service later splits albums among subagents in a multiagent session, the same event matters for another reason. `session.thread_terminated` covers child threads only, and the end of the primary thread surfaces as `session.status_terminated`.